Claude Haiku 3.5 and Claude Haiku 3 are retired on the Claude API, Amazon Bedrock, and Claude Models on Google Cloud (Google managed). Moving Messages API code from either model to Claude Haiku 5.5 takes two rounds of work. First come all the changes that a Claude Haiku 4.5 migration needs, such as configuring adaptive thinking and removing sampling parameters. After that come additional changes to the model ID, the code execution and text editor tool versions, stop reason handling, trailing newline handling, and prompts.